**`claude-haiku-4-5-20251001` as the Claude Instant replacement**

`claude-haiku-4-5-20251001` serves as Anthropic's recommended replacement for all retired Claude Instant models. It takes the place of `claude-instant-1.0`, `claude-instant-1.1` and `claude-instant-1.2` alike, with no separate target per version. Those three IDs were retired on November 6, 2024. A retired model no longer accepts requests, so Claude API code that names one of them has to point at a model that is still available.